**Where automatic model switching applies**

Automatic model switching re-runs a flagged request on a less capable model in the same conversation. For Claude Opus 5.6, Opus 5.5, and Opus 5, it works the same way in Claude on the web, Claude Mobile, Claude Desktop, Claude Cowork, Claude Code, Claude Design, Claude for Microsoft 365, Claude Tag, and Claude Science. The Claude API is the exception: switching works differently there, and customers have to opt into fallbacks and configure them.